A freelance developer building a recipe assistant pours every streamed fragment from the Claude Messages API into one string. When a reply has several parts, they run together, and his code crashes looking for text in an event that has none.

The three content block events have different shapes. `content_block_start` carries a `content_block` and an `index`. `content_block_delta` carries a `delta` and an `index`. `content_block_stop` carries only an `index` besides its `type`, so there is no content to read from it. Because all three include the numeric `index`, he uses it as the key in his Python handler:

```python
if event["type"] == "content_block_start":
    blocks[event["index"]] = {"start": event["content_block"], "deltas": []}
elif event["type"] == "content_block_delta":
    blocks[event["index"]]["deltas"].append(event["delta"])
elif event["type"] == "content_block_stop":
    closed.add(event["index"])
```

Each part of the reply now collects its own fragments.